**Q: I'm new to the Claude API. I have a folder with my team's instructions as a custom skill. How do I get Claude to use it from Python?**

It takes two calls in the Anthropic Python SDK, as shown in the Claude Cookbook custom Skills tutorial published October 15, 2025. First you upload the folder with `client.skills.create(...)`, which returns a skill object with an ID. Then you put that ID in the `container` parameter of a `client.beta.messages.create(...)` request.

```python
from anthropic import Anthropic
from anthropic.lib import files_from_dir

client = Anthropic(api_key=API_KEY)

# 1. Create the skill
skill = client.skills.create(
    display_name="My Skill",
    files=files_from_dir("path/to/skill")
)

# 2. Use it in a message
response = client.beta.messages.create(
    container={
        "skills": [{"type": "custom", "skill_id": skill.id, "version": "latest"}]
    },
    # ... rest of message parameters
)
```

The upload goes through `client.skills`, while the message goes through `client.beta.messages`.